A volunteer maintains the contributor guide for a small open-source weather library. He is adding a paragraph on Python type checking in Claude Code and wants to tell newcomers where the underlying checker comes from, what its package is called, and where its code is hosted.

The tool is Pyright, the Python language server behind the pyright-lsp plugin in Anthropic's `anthropics/claude-plugins-official` repository. Pyright is published under the same package name, `pyright`, in two registries. The npm page is https://www.npmjs.com/package/pyright, and the PyPI page is https://pypi.org/project/pyright/. That shared name appears in both `npm install -g pyright` and `pip install pyright`.

Pyright's own GitHub repository is `microsoft/pyright`, at https://github.com/microsoft/pyright. His guide should keep the two locations apart: the Claude Code plugin lives in Anthropic's repository, while Pyright itself is found at `microsoft/pyright`.